**Q: Before I turn on retention for one of our Workspaces, I'd like to understand what gets kept and whether anyone at Anthropic can look at it.**

Once data retention is on for a Workspace in the Claude Console, Inputs, Outputs, and other data from that Workspace are retained for 30 days by default. Anthropic may access that data for safety and security purposes.

For a Claude API organization on zero data retention, the scope is limited in two ways. Only requests sent after you turn retention on are affected, because the change isn't retroactive. And only the Workspace you selected is affected; your other Workspaces keep their existing treatment.